Changing one routing value looks like a five-minute job to the backend lead at a restaurant-ordering chatbot company, where a pizza franchise is giving up its enhanced-safeguards setup. On Claude Platform, that change is the last of three steps for moving a customer's traffic off Enterprise Frontier Safeguards (EFS).

1. Check the rules for serving customers without EFS. The workspace without EFS can also refuse the franchise's requests once its approval ends.
2. If the franchise holds its own storage bucket, ask before moving anything. The workspace without EFS doesn't use that bucket or its key.
3. Send the requests through the workspace without EFS, still including the franchise's user profile ID.

If the franchise were moving to zero data retention (ZDR), step 3 would use the workspace for ZDR traffic, unless the rules for stopping ZDR apply.